**"ID or ARN": what the Bedrock error is asking for**

"Retry your request with the ID or ARN of an inference profile that contains this model." That sentence closes the HTTP 400 error Amazon Bedrock returns in most regions when a Claude request carries an unprefixed model ID, and it describes two valid fixes. One is the short inference profile ID, such as `global.anthropic.claude-opus-5-6`. The other adds your region and account ID around that value, producing the full ARN: `arn:aws:bedrock:{region}:{account-id}:inference-profile/{inference-profile-id}`.